Citations, plain text documents and custom content documents shared a release date of January 23, 2025. The citations capability launched in the Claude API that day and allowed Claude to provide source attribution for information. The other two are document types, and the Messages API added support for both of them in the same release.